No errors does not always mean no edits. A developer checking whether code alters earlier turns on Claude Sonnet 5.6 can get a clean result even though the system prompt, tools or a prior message changed ahead of a thinking block. In one setting, failing that prefix check raises no error by default, and the API can discard the failing thinking blocks. That setting is a batch, so the test should be run with Messages API requests sent outside one.